Besides its `type`, a `user.custom_tool_result` event in Claude Managed Agents is built from two fields, `custom_tool_use_id` and `content`. The first holds the `id` of the `agent.custom_tool_use` event being answered, an event ID that looks like `sevt_abc123`. The second is an array of content blocks, for example one text block with the tool's output. In this TypeScript SDK snippet, `event` is the `agent.custom_tool_use` event and `output` is the string that your tool returned:

```typescript
await client.beta.sessions.events.send(session.id, {
  events: [{
    type: "user.custom_tool_result",
    custom_tool_use_id: event.id,
    content: [{ type: "text", text: output }],
  }],
});
```